**Q: I've used Terraform for years but not Anthropic's provider. What does the `config` attribute of a listed environment look like inside?**

In the `anthropic_beta_environments` data source of the Anthropic Terraform provider (public beta), `config` is the environment configuration, and it is either Anthropic Cloud or self-hosted. Two nested read-only attributes represent those environment types: `cloud` and `self_hosted`.

The `items.config.cloud` block contains two further nested attributes. `networking` is the network configuration policy, and `packages` is the package manager configuration. The schema for `items.config.self_hosted` lists no attributes at all, so the networking and package details appear only under `cloud`.